**Generating per-tool settings from an admin screen**

A no-code platform for real-estate agents offers a settings page with one row per agent ability. Its developer needs to know what each row should produce in the request.

In Claude Managed Agents (beta), each row maps to an entry in the `configs` array of `agent_toolset_20260401`. The `name` field identifies the tool and takes a built-in name such as `web_search`. The entry can also hold `enabled`, a `permission_policy` that governs how calls are approved, and an optional `type` with the same value as `name`. Whatever the entry sets overrides `default_config`, the baseline for the whole toolset:

```json
{
  "type": "agent_toolset_20260401",
  "default_config": { "enabled": false },
  "configs": [
    { "name": "web_search", "type": "web_search", "enabled": true }
  ]
}
```

Here only web search is on. That particular tool is unavailable on Amazon Bedrock.